**Worked example: a one-hour skew during Claude for Manufacturing onboarding**

Claude for Manufacturing is a plugin in Anthropic's `claude-plugins-official` repository. Its `onboarding` skill asks what timezone each plant system records in, then runs an offset self-check: find one event recorded in two systems, convert both timestamps to a single zone using the declared zones, and compare them. Any difference is the skew.

Suppose a plant declares zones for its MES export and for NetSuite. The check picks one work order completion that appears in both, and the MES timestamp comes out one hour ahead. The user is certain both declarations are correct.

The skill's time-configuration reference settles the dispute in one instruction: "Report the skew; do not override it." The reasoning is that what was observed in the data counts as evidence, while a declared configuration is only a claim. Adjusting the measurement until it agrees with the user would discard the only signal available, and a genuine clock drift is something the plant's IT should hear about.

Claude is told to state the finding plainly and not to argue. The reference supplies this example wording:

> *"Your MES export reads one hour ahead of NetSuite on the same work order completion. I've recorded both declarations as you gave them and flagged the skew, so anything that correlates these two sources will say the alignment is unverified. Worth having IT check the MES server clock."*

The message does three jobs. It confirms that the user's declarations were kept as given, it warns that later correlation of the two systems will be labelled unverified, and it points IT at the server clock.